**Q: If an MCP server already gives Claude the tools, a skill on top of it adds nothing, right?**

It does add something. Anthropic's "The Complete Guide to Building Skills for Claude" lists MCP enhancement as one of three common skill categories: workflow guidance that enhances the tool access an MCP server provides. Such a skill coordinates multiple MCP calls in sequence, embeds domain expertise, supplies context that users would otherwise need to specify, and handles common MCP errors.

The guide's real example is Sentry's sentry-code-review skill, described this way: "Automatically analyzes and fixes detected bugs in GitHub Pull Requests using Sentry's error monitoring data via their MCP server."